**New to MCP auth here. How do I decide which of my tools Claude can use before someone logs in?**

For lazy authentication, where Claude defers OAuth sign-in until a tool needs it, sort your MCP server's tools into two groups. Public tools are those anyone may call. Protected tools act on the signed-in user's data. Claude is able to call the public group before any sign-in has happened, so put a tool there only if it is safe with no identity attached, like browsing a public catalog.

Anthropic's example TypeScript server treats `list_products` as public and `get_my_orders` as protected. The protected names live in a set that the HTTP handler checks:

```ts
const PROTECTED_TOOLS = new Set(["get_my_orders"]);
```

Put your own protected tool names in that set.